**`message-threads-2026-08-12`**

`message-threads-2026-08-12` is the beta identifier for Claude's message threads. The beta is offered on three platforms: the first-party Claude API, Claude Platform on AWS and Microsoft Foundry. Amazon Bedrock and Google Cloud Vertex AI do not support threads. Using server-side `fallbacks` together with a thread is narrower still, since that combination is documented only for the Claude API.